"Is there example code that I can reproduce myself?" is a question a developer might ask before writing an integration with Claude. Claude Platform answers it with a learning resource devoted to replicable code samples and implementations, published at https://platform.claude.com/cookbook. That resource is the Claude Cookbook. Someone who wants a deployable application instead would look at Claude Quickstarts on GitHub.